Suppose an agent built on the Claude Agent SDK should use Read, Glob and Grep with fewer approval prompts while other tools keep their usual permission checks. A hook callback that runs before each tool call (the `PreToolUse` event) can compare the tool name against a list. Tools off the list get an empty object, meaning no decision. Tools on it get `permissionDecision: 'allow'`, with the caveat that this skips most permission prompts rather than every one. In TypeScript:

```typescript
const preInput = input as PreToolUseHookInput;
if (["Read", "Glob", "Grep"].includes(preInput.tool_name)) {
  return {
    hookSpecificOutput: {
      hookEventName: preInput.hook_event_name,
      permissionDecision: "allow",
      permissionDecisionReason: "Read-only tool auto-approved"
    }
  };
}
return {};
```